**Q: I've built plenty of systems that rotate identifiers on a schedule. Any problem giving each customer a fresh Claude user profile every week while we offer them EFS?**

Yes, weekly rotation breaks the requirement. When you offer Enterprise Frontier Safeguards (EFS) to your own customers, called end customers, an end customer's user profile shouldn't change. Plan for each end customer to stay on the same user profile over time. If you do need to change it, don't change it more than once in any 30-day period. A weekly schedule would produce several changes inside a single 30-day period, which exceeds that limit. The once-per-30-days allowance is for cases where a change is needed, so remove user profiles from your rotation schedule altogether.